**Q: Experienced PHP dev, new to the Anthropic SDK. When Claude's API returns a 500 or 429, can middleware look at it or swap in something else before the exception fires?**

Yes, both. Within an Anthropic PHP SDK middleware, `$next` returns a response for every HTTP status, so a 4xx or 5xx arrives as an ordinary response object rather than an exception. The SDK throws its typed exceptions, the subclasses of `Anthropic\Core\Exceptions\APIException`, only after the entire middleware chain has returned.

That ordering gives your middleware the chance to examine the error response and either pass it along or return a replacement. If you read the body while inspecting it, rewind it or return `$response->withBody(...)` with a new body so the SDK can still decode it.